Where do the `<database>` and `<role>` placeholders get their values when you restore a self-hosted Claude Managed Agents backup on Kubernetes? Both appear in the deployment's connection string. When you reuse that string, drop any password and type it at the prompt, and change any certificate path to a local copy of the certificate. The string itself is in the server values file under `migrate.database.url`, or under `database.url` if the first isn't set.